"You" (or "Your"), as defined in the claude-code-playground Individual Contributor License Agreement (CLA) v2.2, means the copyright owner, or the legal entity authorized by the copyright owner, that is making the agreement with Anthropic, PBC. When the contributor is a legal entity, the agreement counts that entity together with all other entities that control it, are controlled by it, or are under common control with it as a single Contributor.